**Our Zoom dashboard also needs phone dial-in usage, operation logs, remote support, a history of past meetings and webinars, and what's coming up. What are those report scopes called?**

Each has its own entry in `granular-scopes.md`, the granular OAuth scopes reference shipped with the partner-built Zoom plugin in anthropics/knowledge-work-plugins. The endpoints and their scopes are:

- Get telephone reports: `report:read:telephone`
- Get operation logs report: `report:read:operation_logs`
- Get remote support report: `report:read:remote_support`
- Get history meeting and webinar list: `report:read:list_history_meetings`
- Get upcoming events reports: `report:read:upcoming_meetings_webinars`

Add `:admin` or `:master` to each name, because those are the forms listed. The upcoming events scope, for example, is written `report:read:upcoming_meetings_webinars:admin` or `report:read:upcoming_meetings_webinars:master`.